`CLAUDE_CODE_WORKFLOW_MAX_CONCURRENT_AGENTS` is an environment variable added in Claude Code 2.1.269 on September 11, 2026. It was introduced to raise the limit on how many agents the Workflow tool runs concurrently within one run, and it was aimed at fan-outs that are inference-bound. The range for its value is 1 to 256. This example uses the top of that range:

```bash
export CLAUDE_CODE_WORKFLOW_MAX_CONCURRENT_AGENTS=256
```